**Q: If I ask for margins, which ones does the 3-statement-model skill include, and where do they show up?**

A: The 3-statement-model skill in Anthropic's anthropics/financial-services repository defines four core margins, intended to track operational efficiency and enable peer comparison. Each divides a profit line by Revenue:

- Gross Margin is Gross Profit / Revenue and measures pricing power and production efficiency.
- EBITDA Margin is EBITDA / Revenue and measures core operating profitability.
- EBIT Margin is EBIT / Revenue and measures operating profitability after D&A (depreciation and amortization).
- Net Income Margin is Net Income / Revenue and measures bottom-line profitability.

Claude is told to display each percentage on the Income Statement directly below its profit line, so Gross Margin % sits under Gross Profit. Margins are added only when the user asks or the template explicitly requires them.